**Q: What are "global instructions" in Claude Cowork, and do I have to paste them in each time?**

No pasting is needed. Global instructions are a standing brief, typically about who you are and how you like work delivered, that you write a single time in Claude's Settings. From then on, Claude references that brief during every session. This covers every chat, and it covers every scheduled task too, meaning the recurring runs you have set up. If your brief says that updates should lead with the recommendation, Claude has that preference available both when you start a conversation yourself and when a scheduled Friday run takes place.